A chess club's app reads photographed scoresheets, and its configuration file needs a list of model IDs that administrators may select. Only models that support Claude vision, which means accepting `image` content blocks, belong on it. Five families qualify.

- Opus: `claude-opus-5-6`, `claude-opus-5-5`, `claude-opus-5`, `claude-opus-4-8`, `claude-opus-4-7`, `claude-opus-4-6` and `claude-opus-4-5-20251101`.
- Sonnet: `claude-sonnet-5-6`, `claude-sonnet-5-5`, `claude-sonnet-5` and `claude-sonnet-4-6`.
- Haiku: `claude-haiku-5-5` and `claude-haiku-4-5-20251001`.
- Fable: `claude-fable-5-2`, `claude-fable-5-1` and `claude-fable-5`.
- Mythos: `claude-mythos-5-2`, `claude-mythos-5-1`, `claude-mythos-5` and `claude-mythos-preview`.

The developer copies each ID exactly, since it becomes the `model` value in a Messages API request such as `client.messages.create` in the Anthropic Python SDK. Two entries include a date suffix that is part of the ID: `claude-opus-4-5-20251101` and `claude-haiku-4-5-20251001`.